`starting_date` and `ending_date` set the period for Get Chat Project Usage and Get Project Usage, two Claude Enterprise Analytics API endpoints that return claude.ai project names along with project IDs. The `ending_date` value is exclusive, so the day that it names falls outside the range. A request for all of November 2026 therefore ends on the first day of December:

```
starting_date=2026-11-01
ending_date=2026-12-01
```